**My Python service is async throughout. Are the browser and computer toolset classes sync only?**

They aren't. Anthropic's Python SDK includes an async class for each of the two toolsets:

- `BetaAsyncAbstractBrowserToolset20260801` for the browser toolset, through which Claude navigates, reads and interacts with webpages.
- `BetaAsyncAbstractComputerToolset20260801` for the computer toolset, through which Claude views desktop screenshots and uses the mouse and keyboard.

The toolsets are in beta. The Python browser toolset guide and the Python computer toolset guide, both in the anthropic-sdk-python GitHub repository, cover these async classes. You still supply the driver, which is the code that operates the actual browser or desktop.